**After my Managed Agents stream drops, I figured I'd keep my in-memory tool call state and carry on from there. Is that how the reference client does it?**

It starts over instead. Each time the TypeScript reference custom tool loop for Claude Managed Agents (beta) connects, it empties its bookkeeping and replays the session's whole event history:

```typescript
seen.clear();
calls.clear();
states.clear();
done = false;
for await (const event of sessions.events.list(session.id)) track(event);
```

`seen` holds processed event IDs, `calls` holds tool calls, `states` holds each call's decision or closed status, and `track` fills them from events. `sessions` is the client's `beta.sessions`. Because of the rebuild, nothing depends on what an earlier stream delivered. The same approach lets a restarted process recover, though a tool that was running when the process died runs again, so make tools safe to repeat.